A `zod` version of `^4.2.0` or later is what a developer should check for once an MCP server has been converted from v1 of the TypeScript SDK to v2; running the formatter and the tests comes next. That advice is from the mcp-builder skill's Node/TypeScript SDK v2 guide, which links the full upgrade documentation at `https://ts.sdk.modelcontextprotocol.io/v2/migration/upgrade-to-v2.md`. The conversion that precedes these checks changes handler context access, registration calls, import statements and `package.json`, and it is performed by the v1-to-v2 codemod published as `@modelcontextprotocol/codemod`.